**Briefing: connector honesty in the product-legal plugin**

*Context.* Part 0 of the cold-start interview, the setup skill of the product-legal plugin in Anthropic's claude-for-legal repository, precedes all product-legal questions. It covers two things, who is using the plugin and what is connected, and the skill describes both as shaping how the plugin works rather than what it can do. This briefing concerns the second.

*What can be connected.* Three kinds of connector are supported: a launch tracker (Jira, Linear, Asana), document storage (Google Drive, SharePoint) and Slack. Users do not need all of them, since file access is enough for the core features. Where a feature lacks its connector, it falls back to a manual method instead of failing silently.

*The rule.* The skill separates two states that are easy to confuse. A connector that appears in `.mcp.json` is merely available; a connector that is responding is connected. Mixing them up, the skill warns, destroys trust. Claude is therefore told to test each connector where it can, for instance by calling a simple MCP tool such as a list or search, and never to award ✓ on configuration alone.

*The report format.*

```
- ✓ [Integration] — connected (tested)
- ⚪ [Integration] — configured but not verified. Open your MCP settings to confirm.
- ✗ [Integration] — not found. [Feature] will fall back to [manual alternative]. [How to connect.]
```

The ✓ follows a successful response. The ⚪ is used when no test is possible and comes with a one-line how-to. The ✗ names both the manual fallback and the way to connect.